To switch off one tool, a developer of a translation-workflow bot wrote `github/add_issue_comment` as its name and added a homemade `notes` field explaining why. Neither choice fits the format.

In the Claude Managed Agents MCP connector (beta), an `mcp_toolset` entry controls the tools that a Model Context Protocol (MCP) server exposes through a `default_config` object and a `configs` array. An entry in `configs` accepts exactly three fields: `name`, `enabled` and `permission_policy`. The `name` is the bare tool name as the server reports it, with no server prefix. The server is already identified by `mcp_server_name`. The corrected entry reads:

```json
{
  "type": "mcp_toolset",
  "mcp_server_name": "github",
  "configs": [{ "name": "add_issue_comment", "enabled": false }]
}
```

Java and PHP spell the longer names `defaultConfig` and `permissionPolicy`, while C# and Go use `DefaultConfig`, `Configs` and `PermissionPolicy`.